# Pull Request Description: Retry Worker Resends Exact Request Bodies

**Summary**

The retry worker for our Claude API calls, written with the Anthropic Go SDK, now resends the saved JSON of a failed Messages request exactly as it was stored.

**Changes**

At enqueue time the worker marshals the `MessageNewParams`. At retry time it decodes the bytes so logging can read the fields, then attaches them:

```go
b, err := json.Marshal(original)
if err != nil {
	panic(err)
}

var params anthropic.MessageNewParams
if err := params.UnmarshalJSON(b); err != nil {
	panic(err)
}
param.SetJSON(b, &params)
```

A new test marshals `params` into `b2` and asserts `string(b) == string(b2)`. That holds because, after the attach call, the struct encodes to the saved JSON and no longer to its fields.

**Dependencies**

`param.SetJSON` comes from `github.com/anthropics/anthropic-sdk-go/v2/packages/param` and is unavailable before SDK v1.20.0. Note the argument order: bytes, then a pointer to the struct.

**Alternatives considered**

`param.Override[T](any)` can send any custom value where a struct is expected, for example `param.Override[anthropic.FooParams](12)` to send a number instead of an object. It is the broader tool, but for restoring parameters `param.SetJSON` is the preferred one, as it spares us the type parameter and tells readers that the JSON is meant to go out unchanged.

`.SetExtraFields(map[string]any)` was also raised. That method is for non-conforming body fields, and its entries overwrite struct fields with the same key; `map[string]any{"x": 0.01}` would send `x` as a float where an int is specified. It must be used with trusted data only, for security reasons, and it does not serve this change's purpose, so it is not used here.